**The `slack_channel` settings level**

`slack_channel` is one of the settings levels listed under `items.sources.enabled` and under `items.sources.environment_id` in the Anthropic Terraform provider's `anthropic_beta_claude_tag_slack_channels` data source. A settings level is the place a setting's value comes from. In both locations, `slack_channel` carries a single read-only String, `slack_channel_id`, which is the channel's identifier and starts with `slch_`.

```text
items.sources.enabled.slack_channel.slack_channel_id          (starts with slch_)
items.sources.environment_id.slack_channel.slack_channel_id   (starts with slch_)
```